A marketing manager invites a freelance illustrator into a campaign channel using a Slack guest account. Later she tags `@Claude` there to draft captions and gets no reply, although Claude answers her in other channels.

The guest account is the cause. By default, Claude Tag is off in Slack channels that include guests, so even a message with a mention goes unanswered. Tagging it again won't help.

An Owner or a Claude Tag admin can turn Claude on where guests are present, and they can choose the scope: one channel, a workspace, or all of Slack. The manager should ask whoever runs her company's Claude plan to change the guest access setting, and she can request it for the campaign channel alone. Until then she can send Claude a one-to-one DM, where every message gets a reply.